Ten tools come with the Claude plugin that Aviary Inc. built for video collections. Two begin with "list" (`list_collections` and `list_videos`), two with "search" (`search_video_moments` and `search_video_summaries`), and two with "segment" (`segment_video_camera_shots` and `segment_video_chapters`). The remaining four are `describe_video`, `extract_video_entities`, `get_video_metadata` and `retrieve_summaries`. The plugin that supplies all ten is Cloudglue, listed in the Claude marketplace.